# Decision guide: semantic, lexical or hybrid search for RAG

A retrieval-augmented generation (RAG) pipeline needs a way to find the document sections that answer a question. The Claude Academy course "Building with the Claude API" describes two methods and a way to combine them.

**Semantic search** uses embeddings and a vector database to find conceptually related content. It understands context and meaning, which suits conceptual questions. Its limit is that it measures conceptual similarity and does not match terms exactly, so by itself it does not always return the best results and may miss an exact term that the user typed.

**Lexical search** uses classic text search to find exact term matches. With the BM25 (Best Match 25) algorithm, it is especially good at technical terms, IDs and specific phrases. It concentrates on term frequency and leaves semantic meaning aside.

**Hybrid search** runs both in parallel and merges what they return.

| What users ask | Method whose strength fits |
|---|---|
| A conceptual question, where context and meaning matter | Semantic search |
| A lookup of an ID such as "INC-2023-Q4-011" | Lexical search with BM25 |
| A lookup of a technical term or a specific phrase | Lexical search with BM25 |
| Both conceptual questions and specific lookups | Hybrid search |

When an application must serve both kinds of question, choose the hybrid. The strengths of the two methods are complementary: semantic search supplies the understanding of meaning, and lexical search makes sure that exact matches are not lost. The combined system is more robust than one that depends on a single method.